**Briefing: StubHub's use of Claude for customer support**

**The company.** StubHub is a large entertainment company located in North America. Anthropic's customer case study calls it the world's leading marketplace for live events. StubHub builds on the Claude Platform and uses Claude to give customers instant support for ticketing issues.

**Reported results.** The case study puts two figures at the top, both tied to StubHub's adoption of Claude for support:

- Wait times for customers fell from over 20 minutes to near-instant responses.
- The cost of customer service operations fell by over 30%, and response quality improved at the same time.

Both numbers are claims made in Anthropic's case study, which does not say which Claude model version StubHub deployed.

**Division of work.** Claude operates alongside StubHub's human agents, and the case study describes the result as fast, accurate and policy-compliant support at scale. Timothy Addison, Engineering Org Chief of Staff at StubHub, explained Claude's share this way: "Claude handles the full customer journey for routine cases, from inquiry to resolution." His statement is limited to routine cases.

**How StubHub frames the change.** Addison said that Claude had altered the company's view of the support function itself. In his words, customer service is "now becoming a core part of our product experience that enhances customer satisfaction." The case study presents this under the theme of turning a cost center into a strategic advantage.